**CMEK has been turned on for our Claude Platform organization. Does that mean we're cleared to run the Admin API calls?**

Not yet necessarily, since that covers one of three organization-level conditions for setting up a customer-managed encryption key (CMEK) through the Admin API. The full set is:

1. CMEK is turned on for the organization.
2. The Compliance API is on.
3. Anthropic has approved the organization for Access Transparency.

The third depends on Anthropic's approval, so confirm that you have it. Beyond these, you also need an access token with the `org:admin` scope, a key already created in AWS KMS, Google Cloud KMS, or Azure Key Vault, and a workspace that retains data, ideally a new one.